Two groups of fields make up an `org_security_control_attestation_updated` activity, which the Activity Feed of Anthropic's Compliance API writes for a change to a Security posture attestation. The standard Activity object fields include `id`, `type`, `created_at`, `organization_id`, `organization_uuid`, and `actor`. The type-specific group has five strings: `control`, `action`, `status`, `previous_status`, and `review_date`. Of those, `status` is the value of the attestation, and `review_date` is its end date.